**Looking up tool statistics and spend for one session**

Questions such as what a session cost, how each tool was used, which resources were mounted, or what happened on each thread could be answered in the Claude Console after August 19, 2026. Cost and session details, statistics per tool, mounted resources, activity per thread, and the raw events were all gathered in the Inspector panel. That panel belonged to the redesigned session viewer, which also organized the transcript by model request and added a minimap of the timeline.